**I uploaded my whole app folder to a project in Claude Code and some things didn't make it, including `node_modules`. Did the upload fail? Also, is there a cap on how many folders I can add?**

That's the expected behavior. When you upload a folder to a project in Claude Code Projects (public beta), hidden files and `node_modules` aren't added.

A cap does exist: one project holds up to 10 folders and Google Drive folders combined. Six uploaded folders plus four Google Drive folders, for example, would fill it. Single files don't count toward that limit of 10, so you can keep adding individual files in the project's **Context** tab after the folder slots are used.